Getting a website online with its own domain, email forwarding and payments, and then having it turn up in search engines and AI answers, is work that one Claude marketplace plugin says it handles from Claude. That plugin is Hermoso, and the claim comes from its listing, which describes the website as the user's own.